Limits on an MCP (Model Context Protocol) tool's inputs can be written straight into the Pydantic model. Integers are bounded with `ge` and `le`, strings with `min_length`, `max_length` or a regex `pattern`, and lists with `max_items`. An ellipsis marks a parameter that has no default; Optional parameters take `default=None` or `default_factory=list`. The Python guide of Anthropic's mcp-builder skill passes all of these, along with a `description`, to Pydantic's `Field`:

```python
name: str = Field(..., description="User's full name", min_length=1, max_length=100)
email: str = Field(..., description="User's email address", pattern=r'^[\w\.-]+@[\w\.-]+\.\w+$')
age: int = Field(..., description="User's age", ge=0, le=150)
```